To put an existing Claude Managed Agents agent to work from a terminal, you open a session that combines it with an existing environment. The result is JSON with more fields than shown here, including the session's ID and state:

```json
{
  "id": "session_01JZCh78XvmxJjiXVy3oSi7K",
  "status": "running"
}
```

With the `ant` CLI, that output comes from supplying the agent ID and the environment ID, here along with a title, to `ant beta:sessions create`:

```bash
ant beta:sessions create --agent <agent_id> --environment-id <env_id> --title "Summarization task"
```